**My colleague's stream has `input_transformations` and mine doesn't**

*We both stream from the Claude Messages API. I've searched my content block events for that array and found nothing. Am I looking in the wrong place?*

Check two things: the header and the event. The `input_transformations` array is tied to a beta header, `thinking-binding-controls-2026-08-01`, so compare your request with your colleague's and add the header if it's missing. Under that header, the array sits on the `Message` object inside `message_start`, the event that opens the stream with empty `content`. Read it there, not from content block events. If a server-side fallback happens mid-stream, the final `message_delta` event carries the array again with the serving model's entries.